`classify_support_request()` is the wrapper function that Anthropic's ticket routing example uses to deploy a Claude classification prompt. It takes the ticket text as a string, sends it to the Claude API, and returns the summary and the intent. The Python signature is:

```python
def classify_support_request(ticket_contents):
```

The name is `classifySupportRequest()` in TypeScript, Go, Java and PHP, and `ClassifySupportRequest()` in C#. A team whose existing automation uses traditional ML should follow that automation's signature instead.